`anthropic.BetaVaultNewParams` is the parameter struct that `client.Beta.Vaults.New` accepts in the Anthropic Go SDK when creating a Claude Managed Agents vault, a container for MCP server credentials. Its `DisplayName` is assigned a plain Go string, with no `anthropic.String` wrapper. Its `Metadata` is a `map[string]string`, suited to values such as an external user ID.

```go
vault, err := client.Beta.Vaults.New(ctx, anthropic.BetaVaultNewParams{
    DisplayName: "Alice",
    Metadata:    map[string]string{"external_user_id": "usr_abc123"},
})
if err != nil {
    panic(err)
}
```

The returned `vault.ID` is what later calls use to add credentials or attach the vault to a session.